The Rooms API reference in the partner-built Zoom plugin (`rooms.md`, in anthropics/knowledge-work-plugins) carries a note about Zoom scopes. It says that scope names are defined per operation and frequently use granular names. Its instruction reads: "Check the API Hub operation page for the exact scopes before implementation." The endpoint tables list method, endpoint, summary and operation ID, so the scopes are looked up on Zoom's page for each operation.